A Model Context Protocol (MCP) server that was still starting could hold up the launch of Claude Code in early versions of the tool. That blocking behavior was removed on April 2, 2025, when the app became able to start up without being held back by MCP server startup. The release that made this change was Claude Code version 0.2.41.